A platform engineer at a company with several Slack workspaces is mapping out what Claude should reach. One repository should be usable everywhere, another only in the engineering workspace, and a third only by a handful of people.

Claude Tag, in beta on the Team and Enterprise plans, sets credentials and repository access at three levels, and each inherits the permissions and memory of the level above it. The organization-wide level applies everywhere Claude Tag is installed, so the first repository goes there. The workspace level covers every public channel inside one Slack workspace and inherits organization-wide permissions and memory, which suits the second. The private channel level adds credentials or repositories on top of what the workspace already grants, which suits the third. A Primary Owner or Owner has to configure this access.